A colleague in the same claude.ai organization who lacks GitHub access to one of a cloud session's private repositories cannot open that shared Claude Code session, because access to every private repository is required through the recipient's connected GitHub account. That colleague may still be able to open a Remote Control session's link without repository access. These rules govern Enterprise and Team plans, whose two visibility settings are **Private** and **Team**.